**Q: My manager won't read a long brand document. I believe the guidelines from Tribe AI's Brand Voice plugin have a short overview near the top. Am I right?**

Yes. Right after the generation metadata, the guideline template in the Brand Voice plugin for Claude Cowork places an Executive Summary. It runs two to three paragraphs and gives an overview of the brand voice. The template prompts the writer with three questions: "What makes this brand distinctive?", "What is the core personality?" and "How should content feel to the reader?" Your manager can read those paragraphs for the distinctive traits, the personality and the intended feel, and leave the voice attribute table, tone matrix and terminology lists that follow for later.